**Python SDK method for setting one member's monthly Claude Enterprise cap? And what comes back?**

Call `set` on the Spend Limits API, under the SDK's `beta` namespace. It writes a per-user override, which is a limit that applies to that one member:

```python
client = anthropic.Anthropic()

spend_limit = client.beta.organization.spend_limits.set(
    scope={"type": "user", "user_id": "user_01AbCdEfGh"},
    amount="500000",
    period="monthly",
)

print(spend_limit.id, spend_limit.amount)
```

The `scope` dictionary identifies the member, and the returned object exposes `id` and `amount`. Watch the units: `amount` is a decimal string in minor units such as cents, so `"500000"` in cents is $5,000, not $500,000. You need an Enterprise Admin API key with the `write:spend_limits` scope. Claude Platform (Claude Console) organizations can't use this API.